Event listeners come before the token, and the token comes before the join: that is the ordering for a Zoom Video SDK session in Unity. The SDK client/context is initialized and listeners are registered first. Next the backend supplies the session token, then the app joins and sets up media streams, and finally it handles participant, media and control events during the active session. The partner-built Zoom plugin for Claude records this order in its Video SDK Unity 5-Minute Preflight Runbook.